**Worked example: routing options for four regions on Claude in Amazon Bedrock**

A team runs workloads in four AWS regions and wants to know how Messages API traffic to Claude in Amazon Bedrock (`bedrock-mantle`) can be routed from each. Three options exist. Global routes across all available regions, an inference profile routes across several regions within one geography, and In-region only marks direct single-region routing without a profile.

1. **Osaka, `ap-northeast-3`.** It offers global and the JP profile. JP covers just Osaka and Tokyo (`ap-northeast-1`), and of the two only Tokyo is marked In-region only.
2. **Sydney, `ap-southeast-2`.** Global and the AU profile apply. The other AU region is Melbourne (`ap-southeast-4`), which carries the In-region only mark that Sydney lacks.
3. **Canada (Central), `ca-central-1`.** Despite its location, this region belongs to the US profile, together with `us-east-1`, `us-east-2`, `us-west-1` and `us-west-2`. Direct single-region routing within that group is offered in `us-east-1`, `us-east-2` and `us-west-2`.
4. **Frankfurt, `eu-central-1`.** It has global and the EU profile. EU also covers `eu-central-2`, `eu-north-1`, `eu-south-1`, `eu-south-2`, `eu-west-1`, `eu-west-2` and `eu-west-3`. Among these, Stockholm (`eu-north-1`) and Ireland (`eu-west-1`) are In-region only regions.

The team next asks about Claude Managed Agents, which has its own endpoint on Amazon Bedrock and its own region list. That list has 14 regions: `ap-northeast-1`, `ap-northeast-2`, `ap-south-1`, `ap-southeast-1`, `ap-southeast-2`, `ca-central-1`, `eu-central-1`, `eu-north-1`, `eu-west-1`, `eu-west-2`, `sa-east-1`, `us-east-1`, `us-east-2` and `us-west-2`. Sydney, Canada (Central) and Frankfurt qualify, while Osaka does not.